A ticketing company's monitoring pages the on-call developer whenever the link between Claude and its seat-map server logs a disconnect. The alerts keep arriving, yet nobody reports a failed request.

The log belongs to the tunnel client for MCP tunnels in Claude Enterprise, and it calls Anthropic's tunnel endpoints `relay`. The line `relay disconnected, reconnecting` is expected, because Anthropic can close a connection at any time, such as during its own deployments. The client reconnects by itself, and new requests use another open connection.

Her alert can watch for these three conditions instead:

- The `attempt` value keeps rising.
- All connections stay down for more than 1 minute.
- A pod stops being Ready.

Any of them means treating the client as one that never connects: run the tunnel client's `doctor` command and fix the check that fails.